A handmade-ceramics marketplace changes the route to its seller-listings MCP server from `http://` to `https://`. The developer wonders whether anything else in the Claude Enterprise MCP tunnel stack has to change.

It does: `mcp-proxy` needs a way to verify an `https://` route, and neither option is active out of the box. If a public certificate authority (CA) signed the server's certificate, the developer turns on `upstream.tls.include_system_cas`, which defaults to `false`. The proxy then trusts public CAs, along with any CA that was added to the image.

```yaml
upstream:
  tls:
    include_system_cas: true
```

The alternative is `upstream.tls.ca_file`, which has no default. It holds the path of a CA bundle, and the developer must mount that bundle in the proxy's container. An `https://` route needs one of these two settings.